**Recovery order after my own edit canceled the request**

*Q: My mistake: I changed our OAuth app, an app review began, and our connector's review request vanished. Should I file a fresh one right now to save time?*

Hold off until the app's review is over. The order is to wait for the review of the OAuth app to end and then request the connector review again.

The cancellation is expected behavior for sign-up from your connector, the beta feature that offers **Continue with Claude** in a dialog box when someone adds your connector in Claude. A change to the app that starts a review cancels an open connector review request and sends its connectors back to **Test link only** or **Not approved**. You make the new request yourself once the app's review has finished.